Replying to Indonesian or Korean users with any Claude model is possible through the Messages API on four platforms where Managed Agents is absent from the availability listing. A developer on one of them should plan multilingual work around Messages API requests. The four are Claude Models on Google Cloud (Google managed), Microsoft Foundry, Amazon Bedrock and Amazon Bedrock (bedrock-runtime), and the feature in question is Claude's multilingual support.